Who should create and update resources in a production system on Claude Managed Agents (beta), and who should run sessions? Anthropic's recommended split gives creating and updating to the `ant` CLI, and gives sessions, opened with the saved agent ID, to the application. If a Java app has no choice but to provision from code, its create call runs during setup, never while serving a request. The CLI's share is called the control plane, and the application's share is the data plane.